USD 11,304 is the self-employment (SE) tax on an illustrative net profit of USD 80,000 at 2025 rates. Multiplying the profit by 92.35% gives an SE tax base of USD 73,880, and 15.3% of that base yields the tax. Dividing by two gives USD 5,652, the deductible half. These numbers form the worked example in `calculation-assumptions.md`, a reference file of the tax-season-organizer skill in Anthropic's Small Business plugin.